Someone whose employer keeps HR records in UKG can work with that information from inside Claude. Looking up a coworker, viewing an org chart, checking a time-off balance, and requesting or tracking leave are the tasks covered. The plugin that brings an organization's UKG HR and workforce data into Claude for these purposes is UKG Bryte, which appears in the Claude marketplace with an "Add to Claude" button.